# Asking Claude about a slide deck attached to an email

A deck that arrives as a `.pptx` attachment is handled in PowerPoint, unlike `.xlsx` and `.docx` attachments, which Claude reads inline in Outlook. The user opens the presentation there, with the email thread already available to Claude as context. What carries the thread over is context sharing between Claude for Outlook and Claude for PowerPoint, Word, and Excel, called Work across M365 apps. The Outlook add-in is offered to Pro, Max, Team, and Enterprise plans and over third-party platforms, while the Free plan does not have it.